Opus 5.5, identified as `claude-opus-5-5`, is the model that Anthropic's changelog tells developers to migrate to in order to keep using fast mode after it ends for Claude Opus 4.8 on November 30, 2026. The model name changes, and the fast mode setting `speed: "fast"` is left as it is.

Before:

```
model: claude-opus-4-8
speed: "fast"
```

After:

```
model: claude-opus-5-5
speed: "fast"
```